**Two functions to edit so that Claude sees interim output**

A four-minute test run may print failures long before it ends. Async tools on the Claude Messages API can pass such output to Claude as progress updates while the call is still running, but the sample Python loop from "Build an async tool loop" doesn't send them. Begin with the code that waits for and collects results, because completed calls are all that it handles. That code is `take_finished`, and it must learn to pick up new output too. After that, change `add_results`, which writes the results into `messages`.